Holding a valid license for a data provider satisfies only one of two requirements for querying that provider through Anthropic's financial data provider connectors. The other requirement is Claude for Financial Services, the solution that includes Claude Enterprise with capabilities specialized for financial analysis. A firm that wants Claude to reach Daloopa or S&P Global through these connectors therefore arranges the product and the provider licenses.